A marketing analyst who recently moved to Snowflake keeps forgetting how to round a date down to its month, step back a day, or count the days between two dates. The example skill from `data-context-extractor`, in the `data` plugin of Anthropic's repository anthropics/knowledge-work-plugins, keeps these in its Snowflake dialect notes as three date functions:

```sql
DATE_TRUNC('MONTH', date_col)
DATEADD(DAY, -1, date_col)
DATEDIFF(DAY, start_date, end_date)
```

In these notes the unit is quoted in `DATE_TRUNC` and unquoted in `DATEADD` and `DATEDIFF`. The queries for the example's fictional company, ShopCo, put them to work. Daily GMV by Channel limits itself to recent orders with `DATEADD(DAY, -30, CURRENT_DATE())`, and Customer Cohort Retention groups customers with `DATE_TRUNC('MONTH', first_order_date)` before measuring months since the first order with `DATEDIFF`.